A data analyst at a logistics firm wants to start a multi-view shipment dashboard as a claude.ai artifact and does not want to wire up a React project by hand. Anthropic's web-artifacts-builder skill, a folder of instructions and scripts for building complex artifacts, begins with an initialization script that creates a new React project. The skill gives two commands, one to create the project and one to move into it:

```bash
bash scripts/init-artifact.sh <project-name>
cd <project-name>
```

For his dashboard, the placeholder becomes a name of his choosing:

```bash
bash scripts/init-artifact.sh shipment-dashboard
cd shipment-dashboard
```

The same name appears in both lines, since the second command enters the folder that the first one made. From there, the next step in web-artifacts-builder is to develop the artifact by editing the generated files.